The `action_urls` endpoint, `POST /v1/user_profiles/{id}/action_urls`, uses one status code for two failures when you request a Verification Portal enrollment link from the Claude API. It answers `404` when it can't find the user profile ID in the path. It also answers `404` when your organization isn't enabled to create enrollment links. Since the status alone doesn't separate them, start by confirming that the ID is correct.